Organizations that already run an identity provider, whether AWS IAM, Google Cloud, or some other standards-compliant OpenID Connect (OIDC) issuer, can reuse it to authenticate their software to the Claude API. The provider hands each workload a short-lived OIDC token, and that token is the basis for the workload's access. Anthropic calls this capability Workload Identity Federation, abbreviated WIF.